**Q: I've integrated a few shipping APIs before. I take it the Sendcloud plugin for Claude has no tool for token exchange or for finalizing an order with a carrier?**

It lists tools named for both. The Sendcloud listing in the Claude marketplace includes `auth_OAuth2TokenExchange`, whose name refers to an OAuth 2 token exchange, and `carriers-dp_scp_post_dp_carrier_finalize_order`, whose name refers to finalizing a carrier order. A third tool, `compat_scp_post_compat_shipping_options`, sits under the `compat` prefix and is named for shipping options.

These three appear in the same tool list as the plugin's analytics, brand, contract, duties and taxes, dynamic checkout and event-subscriptions tools, which Claude uses with a connected Sendcloud account.